**Questions and answers: where data goes under Enterprise Frontier Safeguards**

Enterprise Frontier Safeguards (EFS) lets companies that build on Claude offer eligible customers zero data retention (ZDR) alongside automated safety monitoring, Anthropic's layer that looks for misuse across many requests.

**Who supplies the storage?**
Either the company building on Claude or its customer brings the storage for inputs and outputs. Once data is delivered there, no copy stays with Anthropic or the cloud provider. Automated safety systems write safety data to that party's own cloud account and read it for monitoring.

**What does the storage owner control?**
The owner sets access policies and audit logging, encrypts safety data with its own keys, and reviews Safety Cases, the potential risks that monitoring flags.

**What does Anthropic receive?**
Anthropic gets safety correspondence and monitoring metadata. It never receives inputs, outputs, or excerpts.

**Does a person at Anthropic or the cloud provider review the data?**
No. One of Anthropic's three EFS guarantees rules out human review by either party, and only automated safety monitoring and the storage owner access stored inputs and outputs. Another guarantee is that neither party retains the customers' data.

**Is the data used for training?**
The third guarantee says it is not. Inputs and outputs are used only for automated safety monitoring, never to train models or classifiers.

**Can the building company see flagged content?**
It can under the "You manage" option, in which its team stores safety data and reviews cases on customers' behalf and can access the flagged inputs and outputs. That option means less setup for each customer, and the company is then the party that has EFS ZDR.